**Won't zero values serialize as a blank tool name?**

*I know Go well enough to be suspicious: an unset string field marshals as empty. If I leave `Name` and `Type` off the web search tool, surely the Claude API receives nothing useful?*

That reasoning applies to ordinary strings, and these fields are not ordinary strings. On Anthropic-defined tool structs in the Anthropic Go SDK, `Name` and `Type` are `constant.*` types whose zero value marshals correctly. An empty literal is therefore a full declaration:

```go
Tools: []anthropic.ToolUnionParam{
    {OfWebSearchTool20260318: &anthropic.WebSearchTool20260318Param{}},
},
```

Your suspicion does hold for tool search. `ToolSearchToolRegex20251119Param` and `ToolSearchToolBm25_20251119Param` have a string-enum `Type`, and you must set it yourself on those two.